**Cost cleanup flagged an S3 bucket that no workspace points to. Revoke Anthropic's access?**

*It used to back one of our workspaces under Enterprise Frontier Safeguards. Unused means disposable, I'd think.*

Leave it in place. With Enterprise Frontier Safeguards (EFS, in beta), a customer-owned bucket that a workspace once used, and that no workspace uses now, has the status **Draining** in the Claude Console. In that state your organization has to keep two things: the bucket itself and Anthropic's access to it. The same rule covers Google Cloud Storage buckets.

If your cleanup is automated, have it read the state first. For Amazon S3, the Admin API reports `status.type` as `draining`. That differs from `available` (**Ready** in the Console), which describes an activated bucket that no workspace uses.